Which tool should run second often depends on what the first one returned. Claude can settle that with an `if` statement in a Python script: a size below 10000 leads to `read_full_file`, and any other size leads to `read_file_summary`.

```python
path = "/tmp/example.txt"
info = json.loads(await get_file_info({"path": path}))
if info["size"] < 10000:
    print(await read_full_file({"path": path}))
else:
    print(await read_file_summary({"path": path}))
```

The script runs in the code execution container, and your application executes each of these custom tools when asked. On the Claude API, this pattern is called conditional tool selection and belongs to programmatic tool calling, available with `code_execution_20260120` or a later code execution version.